A chemistry teacher's side project asks Claude, through the Claude API, to generate small web pages that explain reactions. He pictures molecules moving across the screen and a temperature slider that students can drag, yet his prompt mentions neither. He wrote it for an earlier Claude generation and is updating it for a current model.

When a prompt migrates to current Claude models, particular features such as animations and interactive elements should be requested outright whenever they are wanted. His wish list therefore belongs in the prompt text itself:

```text
Build a web page that explains the reaction of baking soda with vinegar.
Animate the gas bubbles rising. Add a temperature slider that students can
drag, and a button that restarts the animation.
```

Each moving or clickable part is now named, and Claude has no need to infer it.